**When sandbox starts fail with an S3 mount error on Amazon Bedrock**

For a Claude Managed Agents agent on Amazon Bedrock (beta) whose `skills` include an `s3_mount` entry (an S3 folder of skills), an unsuitable runtime shows up in one of two ways. Either creating the session returns a 400 error, or each sandbox start ends in `s3_mount_error`. A suitable runtime is an AgentCore Runtime on platform version V2, or one of its endpoints, with an image capable of mounting S3 folders. The session names it in `environment_id`.